# Timeline: what one plugin version's scan reports over a week

The Plugins API, which only Claude Enterprise organizations can use, reports the content scan of a plugin's served version in `content_scan`. This imagined week follows one served version.

**Monday.** No scan has ever run, so `content_scan` is `null`.

**Tuesday.** A first scan starts, and the field becomes an object with `status`, `assessment`, and `reason`. The status is `processing`. The other two fields are `null`, because only a `completed` scan carries an assessment.

**Wednesday.** The scan finishes:

```json
{"status": "completed", "assessment": "warn", "reason": null}
```

The four possible assessments are `pass` (nothing found), `warn`, `fail` (a finding that blocks use), and `unknown` (no verdict). This `warn` has two possible meanings: the scan found something that does not block use, or the scan failed and was allowed in claude.ai. With `warn` or `fail`, `reason` holds the main concern, and `null` means that the scan reported none.

The plugin's `updated_at` did not move, since a change to `content_scan` alone never touches it. Installation settings and shares leave it alone too. It moves when the served version changes, when the plugin becomes pinned, and normally when a new version is stored. A waiting version moves it on becoming served, not necessarily on being stored.

**Friday.** A second scan of the same version ends in an error, yet the API still shows Wednesday's result. Among several scans it reports the newest completed one, even when a later scan is `processing` or `errored`.

**A different week.** Suppose Tuesday's scan had ended with no reportable result. The status would read `errored`, `assessment` would be `null`, and `reason` would say why no assessment exists instead of naming a concern. Apart from `errored`, `warn`, and `fail`, `reason` is always `null`.